A developer who wants to run Claude Managed Agents sessions in a self-hosted sandbox may ask which model offers that capability outside of beta. No model does at present. The ready-made processes that poll the work queue, claim sessions and execute tool calls are called prebuilt self-hosted workers, and they carry beta status across all models. This is true whether the worker is started with the `ant` CLI or built from the Python, TypeScript or Go SDK.